# How to Size a Long-Document Workload for Claude Fable 5.1

**1. Check the input types.** Claude Fable 5.1 accepts text and images. Its replies are text.

**2. Convert words to tokens with the right ratio.** A tokenizer is what splits text into the tokens that a model counts. The current Claude tokenizer arrived with Claude Opus 4.7, and on it 1M tokens equals roughly 555k words or 2.5M Unicode characters. Models from before that change fit about 750k words in 1M tokens.

**3. Compare the result with the context window.** The window on Claude Fable 5.1 is 1M tokens. Take a 600,000-word archive: the older ratio gives about 800k tokens, while the current one gives about 1.08M, which exceeds the window. Estimates carried over from older models can therefore be too optimistic.

**4. Bound each response.** Plan for at most 128K output tokens per synchronous Messages API response. Do not count on the 300k limit that the `output-300k-2026-03-24` beta header enables on the Message Batches API. The supported models are Claude Opus 5.5, Opus 5, Sonnet 5.5, Sonnet 5, Haiku 5.5, Opus 4.8, Opus 4.7, Opus 4.6 and Sonnet 4.6, and Claude Fable 5.1 is not one of them.

**5. Plan effort for follow-up questions.** The `effort` parameter steers how deeply Claude Fable 5.1 thinks. When the documents are held in the prompt cache and questions range from simple lookups to cross-document analysis, use per-message effort. It lets you adjust the effort level partway through the conversation while the prompt cache stays valid.